Anthropic's "The Founder's Playbook: Building an AI-Native Startup" calls finding product-market fit the hardest problem in the early startup lifecycle and says the founder's challenge at the Launch stage becomes keeping it. The guide names four failure modes to watch for at that stage: technical debt comes due, the founder becomes the bottleneck, security and compliance are no longer deferrable, and the company expands before it is ready.